# Troubleshooting: Claude Sonnet 5.6 agents that change behavior with no API error

These symptoms can appear after an agent moves from Claude Sonnet 5.5 to Claude Sonnet 5.6 on the Claude API, even though every request succeeds.

**The agent loses information from earlier tool calls.** Check whether context editing is enabled. This beta feature can clear old tool results out of a conversation. Claude Sonnet 5.5 receives a warning beforehand, and Claude Sonnet 5.6 receives none. Verify that the agent stores the results it will need before they are cleared.

**The model talks about its writing speed, or quotes text you never wrote.** The API places a short note in the system prompt that gives Claude Sonnet 5.6 its approximate writing speed, and the model might mention the speed or repeat the note. Removing your own system prompt won't help, because the note is added regardless, and there is no request parameter that disables it. Its text is not billed. It does count toward the context window and toward any task budget on the request.

**Time estimates don't fit your team, or a plan has no schedule.** Claude Sonnet 5.6 bases rough time estimates on that writing speed. Given a task, it usually estimates as though it will do the work itself. Its plans might also skip timelines and waiting periods, a rollout for example. Request a timeline directly and state who is doing the work.

**The stream goes quiet while the model reasons.** Under `display: "summarized"`, Claude Sonnet 5.6 holds each thinking summary until the reasoning is complete, while Claude Sonnet 5.5 streams it during the reasoning. The rest of the response is still streamed. Update the client so that it shows progress and avoids timeouts during the gap.